A migration that halts, or a server that won't run, during a move of self-hosted Claude Managed Agents from 0.17.0 or earlier to 0.20.0 can come from how the database is addressed. The migration is the upgrade's schema change, and it can't be undone. Operators who put a connection pooler in front of the database, or who wrote their own database settings, should inspect their connection strings for the forms that cause these failures.